**Q: Am I right that Brex could run Claude without moving data processing outside its existing AWS security setup?**

Yes, that is how Brex software engineer Jin Shao described it in Anthropic's customer case study. Brex already hosts its services and databases on Amazon Web Services (AWS), so Shao called implementing Claude in Amazon Bedrock "a natural extension that maintained our security posture." The integration lets Brex use AWS IAM, the identity and access management service, for access control. It also lets Brex keep all data processing within its existing security boundaries, which Shao described as "essential for handling sensitive financial information."